**Design note: sending user profile IDs from a gateway that routes to the Claude API and Amazon Bedrock**

*Why we attribute.* Our gateway serves end customers, which is the situation user profiles (`/v1/user_profiles`) are meant for, along with platforms and resold API access. When a request carries a customer's profile ID, a safety enforcement action can be directed at that customer rather than our entire organization. A request without one isn't tied to any customer.

*Granularity.* We map one profile to each customer company. A company with forty employees using the gateway still has one `uprof_` ID, not forty.

*Transport on the Claude API.* The ID is sent in the `anthropic-user-profile-id` header, and it must accompany every request made for that customer. Services that use an SDK or the `ant` CLI set the `user_profile_id` argument, adjusted to that SDK's casing.

*Transport on Amazon Bedrock.* The header is replaced by a body field named `user_profile_id` at the top level of the request. Only some Bedrock models and endpoints take this field, and sending it anywhere else can produce a 400. The Bedrock adapter therefore consults a list of supported models and endpoints, and omits the field for all others.

*Bedrock prerequisites.* Bedrock has no user profile endpoints. We create profiles in our Claude API organization and link our AWS account to it before sending IDs. A successful Bedrock response does not confirm that the ID matches a profile.